Reviews on Sofia's firmware repository seem lighter to her than they were a month ago, and she suspects someone lowered how thorough they are.

She can check in the Compliance API activity feed (`GET /v1/compliance/activities`). A `claude_code_review_repository_updated` activity, recorded when a Claude Code Review repository configuration is updated, carries `review_level` for the level now set and `previous_review_level` for the level before the change. Each is "low" (Quick), "medium" (Standard) or "high" (Deep). This excerpt shows a move from Deep to Quick:

```json
{
  "previous_review_level": "high",
  "review_level": "low"
}
```

If `review_level` is absent, the repository has no level set. It then uses the organization-wide level, found in `review_level` on the `claude_code_review_config_updated` activity, or Standard if no organization-wide level is set either. `previous_review_level` is absent when no level was set before the change.